`thread_fingerprint_mismatch` is a 400 error from the Claude Messages API's message threads feature (beta), which keeps a conversation on the server so that later requests send only new messages. The API returns it when a request changes a fixed field, meaning a setting such as `model`, `thinking` or `tool_choice` that must be the same on every request of the thread. The error names the fields that differ. To use a new value, start a new thread: send the full conversation in a request with `"thread": {"type": "create"}`.